Age verifications of users are no longer logged in the Claude Compliance API activity feed (`GET /v1/compliance/activities`). An absence of recent entries therefore says nothing about whether verifications took place. Older entries have not disappeared: the endpoint keeps returning those that were recorded before the type was retired. These earlier records carry the `type` value `age_verified`.